A developer opens Claude on a new laptop and, instead of the usual browser login, gets a message telling her to install the AWS CLI and sign in again. She asks IT what went wrong.

Her company runs Claude Desktop on third-party inference (3P) with Amazon Bedrock using a named profile (`inferenceBedrockProfile`), which requires AWS CLI v2 on the device. The app normally runs `aws sso login` on the user's behalf. When `inferenceBedrockAwsCliPath` is unset, the app looks for the `aws` executable on PATH. If it can't find the AWS CLI, it has no way to run the login command and shows that message. She can install the AWS CLI and sign in again. If the CLI is already installed, IT can set `inferenceBedrockAwsCliPath` to the executable's absolute path.